**Watching a resource change on a legacy MCP connection**

To see when a resource changes on a server connected in the legacy protocol era (MCP before revision 2026-07-28), subscribe to it in the MCP Inspector and watch the last-updated time on its tile. That timestamp gets set when the server emits `notifications/resources/updated`. A legacy subscription shows up as a URI in the Subscriptions list with no badge describing stream status. The message behind the **Subscribe** button in this era is `resources/subscribe`.